One login, one account and one organization at a time define how far a single connection between Claude and Productive reaches. Every user signs in separately with personal Productive credentials, the authorization extends to no account but that one, and a connection spans just one Productive organization at once. Those are the access terms of the Productive connector on the Claude marketplace.